An outside contributor wants to tidy an awkwardly named argument and is frustrated to see the pull request blocked. He asks the reviewer how to get the cleanup in without hurting people who wrote their configurations months ago. REVIEW.md in the anthropics/terraform-provider-anthropic repository expects the reviewer to answer this in the finding: when a compatible alternative to a breaking change exists, the finding gives it. The document names five such alternatives: deprecate first, accept both spellings for a release, add a state upgrader, narrow the condition, or keep the old default. For the rename, the reviewer can suggest deprecating the old argument first or accepting both spellings for a release. REVIEW.md adds that a break declared with a `!` in the title or a `BREAKING CHANGE:` note gets the same finding, with the compatible alternative spelled out.